A colleague who receives a Claude Science analysis from you can be given a summary, the notebook, the list of packages and the results all together, but that bundle leaves out the input data files that you used. To produce it, ask Claude in the chat for an export of the analysis.